Last week, a marketing-automation company covered a client's Claude requests for two days while the client topped up its account. Now the client asks which requests were charged to it, and developer Amara hopes the usage reports hold a ready answer.

The company offers linked billing (beta), which lets a platform choose on each request whether it or the customer's linked Claude Console organization pays. Both monitoring views, the User profiles page in the Claude Console and the Usage and Cost Analytics API (beta), include every request for a customer, whoever paid. The client's usage therefore mixes the covered days with the rest.

Amara's platform should keep its own record of which requests were customer-paid. A natural moment to log it is at send time: customer-paid requests carry `billing_policy` with `bill_to` set to `user_profile`, and platform-paid requests omit `billing_policy`.